**Using a search MCP server you already run, or AgentCore**

An organization that already operates a search MCP server, or that uses Amazon Bedrock AgentCore Gateway, can let Claude Desktop on third-party (3P) search through it. AgentCore needs the Web Search target enabled and JWT authentication set up through the organization's identity provider, and it is offered in commercial AWS regions. Searches remain within the organization's boundary only if the server's hosting location does. Either server is added as a remote `managedMcpServers` entry, the option known as remote search MCP.